Research is a capability of the Claude apps, announced by Anthropic on April 15, 2025, that lets Claude search in two places for the same question. One is the user's internal work context, such as the email, calendar and documents in a connected Google Workspace account. The other is the web. Anthropic's stated aim for the feature is to help users make decisions and take action faster than before.